An orchard cooperative's spray-schedule advisor was built two model generations ago, and its only developer, Hollis, has put off the upgrade. He expects a week of edits, and he worries that an automated tool would change lines he couldn't later account for.

The `claude-api` skill fits this job. It is an open-source Agent Skill that ships with Claude Code and gives Claude reference material for the Claude API. Its `migrate` subcommand moves a codebase to a newer Claude model. Hollis types the subcommand and follows it with an ordinary sentence:

```text
/claude-api migrate this project to the latest Claude Opus model
```

While Claude edits, the skill says what each change is and why it makes it. Hollis can therefore follow the reasoning behind every modified line instead of reverse-engineering a silent diff afterward.